**I'm sketching a parser for the activities endpoint in Anthropic's Compliance API. My assumption is that there are only a dozen or so activity types, so I could write a handler for each by hand. Is that about right?**

No, the number is far larger. For `GET /v1/compliance/activities`, the endpoint that lists compliance activities for the authenticated tenant, the `ActivityListResponse` type is a union of 714 activity types. A union here means that a value takes the form of one of the listed alternatives. Anthropic's API reference writes the definition like this:

```
ActivityListResponse = AbuseDecisionReceived or AccountDeleted or AccountMigrationCompleted or 711 more
```

The three named types, `AbuseDecisionReceived`, `AccountDeleted` and `AccountMigrationCompleted`, plus the 711 others give the total of 714.